A privacy reviewer keeps getting assessments with long lists of worries that could apply to any product, and she notices the product teams have started skipping straight to the end. The pia-generation skill in Anthropic's privacy-legal plugin sets a standard aimed at this habit. Risks in a Privacy Impact Assessment should be "specific and tied to the design," not generic. The skill's reason is that bad risks pad the document and train readers to skim. Its target is stated as a number: "Aim for 2-5 real risks, not 15 padded ones." In the default template, each risk row carries the same reminder, asking for a specific risk tied to the design rather than "data breach" written generically. The reviewer can use that rule to cut a draft down to the few risks that arise from how the feature works.